**A teammate told me Claude can't call several tools in sequence unless interleaved thinking is active. True?**

No. Claude can chain tool calls whether interleaved thinking is in use or not. Interleaved thinking, which is Claude's reasoning between tool calls on Claude Platform, affects only where the thinking appears in a turn.

Picture an agent that fetches a product record and then a supplier record. Without interleaving, Claude thinks once at the start of the turn, makes the first call, and goes straight to the second when the result arrives. With interleaving, the same two calls can happen, but Claude has the option of reasoning about the product data before it requests the supplier. Both versions chain tools; only the second can pause to think in between.